Aroha runs a café in New Zealand, keeps her books in Xero, and asks Claude to get her ready for tax time. The `tax-prep` skill in Anthropic's small-business plugin can do part of that, because its tax math is US federal only.

Before Step 1, the skill tells Claude to read `Country` from the `## Business context` block. For a business outside the US, Claude is told to say so in one line and then run Step 1, in which the `month-end-prep` skill closes the books. Aroha receives the closed-books packet for her accountant in place of a US estimate or a 1099 list. The instruction on the remaining step is direct: "Do not run the US calculation."